At an online pet supply shop, Kenji's one Messages API request has failed its test on real tickets even after he improved the prompt. He wonders what to build next on Claude Platform.

He tries to write the steps down before any ticket arrives. For most tickets he can: sort the message, then answer it with the matching prompt. A task that splits cleanly into fixed steps like this fits a workflow, which is several requests to Claude in an order his code sets.

Some tickets resist the exercise. A reply may need Claude to look up the customer's order, and what it checks next depends on what it finds there. Those steps can't be listed ahead of time, so a workflow no longer fits them. Kenji builds the workflow for the tickets whose steps he can list.